**Q: A friend told me that any paid Claude plan gives you the Fable model on the same terms. Is that true?**

No. Every paid Claude plan has a route to Fable, but the terms differ. On Pro, Fable is available through usage credits. On Max and Ultra, Fable can use 50% of weekly limits, meaning the usage limit that applies every week. Team gets the same 50% of weekly limits, but on premium seats. Both Enterprise plans, self-serve and sales-assisted, list Fable simply as included.

The Free plan has no access to Fable. Anthropic's pricing page notes that usage limits apply, and that how fast you reach one depends partly on the model you use.